**How do I add my own trusted infrastructure to Claude Code's auto mode and still keep the built-in entries?**

Put the literal string `"$defaults"` in the `autoMode.environment` array, which is the list telling the auto mode classifier what you trust. Its position doesn't matter, so it can go anywhere in the array. This example keeps the default entries and adds a company's repos, buckets, domains, and services:

```json
{
  "autoMode": {
    "environment": [
      "$defaults",
      "Source control: github.example.com/acme-corp and all repos under it",
      "Trusted cloud buckets: s3://acme-build-artifacts, gs://acme-ml-datasets",
      "Trusted internal domains: *.corp.example.com, api.internal.example.com",
      "Key internal services: Jenkins at ci.example.com, Artifactory at artifacts.example.com"
    ]
  }
}
```

Save it in `~/.claude/settings.json` or managed settings, since the classifier skips `autoMode` blocks in project settings files.